**Easily confused names in the Anthropic Python SDK**

Installed with `pip install anthropic`, the Anthropic Python SDK connects Python code to the Claude API. It handles synchronous and asynchronous operations and streaming, and it integrates with Microsoft Foundry, Amazon Bedrock, Claude Platform on AWS and two Google Cloud offerings. Several of its names come in pairs that are worth telling apart.

**`vertex` and `google_cloud`.** Both are pip extras (optional additions named in brackets) for Claude Models on Google Cloud. They differ by who manages the offering.

```bash
pip install "anthropic[vertex]"        # Google managed
pip install "anthropic[google_cloud]"  # Anthropic managed
```

**`httpx2` and `aiohttp`.** These are HTTP backends. The SDK uses `httpx2` by default. The `aiohttp` backend is an optional replacement that improves async performance and concurrency.

**The `aiohttp` extra and `DefaultAioHttpClient`.** Switching backends takes both. The extra is installed with `pip install "anthropic[aiohttp]"`, and the class, imported from `anthropic`, is what the async client receives:

```python
import asyncio
from anthropic import AsyncAnthropic, DefaultAioHttpClient


async def main() -> None:
    async with AsyncAnthropic(http_client=DefaultAioHttpClient()) as client:
        message = await client.messages.create(
            max_tokens=1024,
            messages=[{"role": "user", "content": "Hello, Claude"}],
            model="claude-opus-5-6",
        )
        print(message.content)


asyncio.run(main())
```

**The API key and `anthropic-workspace-id`.** The key authenticates the request, while `anthropic-workspace-id` is a request header that carries a workspace ID. Set that header when the key is a personal or service account key scoped to the organization.

**API keys and Workload Identity Federation.** These are two authentication options for the Claude API, and Workload Identity Federation is available alongside keys.